**An early-compaction value that the Code tab no longer honors**

Because he likes conversations condensed early, Bilal put `CLAUDE_CODE_AUTO_COMPACT_WINDOW` in his own Claude Code settings with a value well under 200K. The same settings hold a gateway address. In Claude Desktop's Code tab, where he works on Anthropic's API, long sessions now run on as if the value were absent.

Claude Code 2.1.332 (November 25, 2026) changed the Code tab on Anthropic's API to ignore a `CLAUDE_CODE_AUTO_COMPACT_WINDOW` under 200K when it is in the user's own settings beside a gateway address. All of those conditions describe Bilal's setup, so his value is skipped.

The replacement is the `/autocompact` command. Bilal uses `/autocompact` in the Code tab instead of relying on the variable to govern automatic compaction there.